Due diligence is a common use case for Claude for Financial Services. Claude can process multiple documents in a single request and can work through hundreds of documents from a data room. From them it extracts key commercial terms, financial metrics and risk factors. It also identifies material issues, creates data extraction templates and organizes findings for review. Large files or numerous documents may exceed Claude's input limit.